The ad copy reference for the ad-manager skill in Anthropic's Small Business plugin requires an ad to match its landing page, the page a person reaches after clicking. Its example is an ad promising USD 89 that lands on a page with no price, which the reference calls "the fastest way to waste a budget."